**Which Anthropic training policy applies to a Free, Pro or Max account**

Someone running Claude Code from an account on the Claude Pro plan should not assume that Anthropic's no-training default for commercial products describes their situation. Accounts on Claude Free, Pro and Max count as consumer products, including while they use Claude Code, and the Anthropic Privacy Center treats them in an article of their own. The promise not to train on inputs or outputs by default, barring explicit feedback, bug reports or other permission, is written for commercial offerings like the Anthropic API and Claude for Work.